A reviewer who reads a pull-request comment containing a Terraform plan, or an engineer who opens a CI log with plan output in it, sees the values configured for Anthropic resources. The plan shows what Terraform also stores, unencrypted as plain text, in its record of the configuration, which is called state. This is how the beta Anthropic Terraform provider's configured values are handled, with write-only arguments standing apart because Terraform records them in neither location.